Tomás, a freelancer building an in-chat wine list for a restaurant group, sees an empty box where his panel should be. His first script line pulls the library from a public CDN with `import { App } from "https://esm.sh/..."`.

That import is the cause. The `build-mcp-app` skill in anthropics/claude-plugins-official warns against it: an MCP app widget runs in an iframe whose CSP (content security policy) blocks the transitive dependency fetches, so the widget renders blank. The library has to be inside the HTML already. Tomás puts a `/*__EXT_APPS_BUNDLE__*/` placeholder in the widget's script. At startup his server replaces it with the contents of `@modelcontextprotocol/ext-apps/app-with-deps`, and the widget takes the class from a global.

```html
<script type="module">
  /*__EXT_APPS_BUNDLE__*/
  const { App } = globalThis.ExtApps;
</script>
```